**Two sides of a Linked billing test: the app owner and the tester**

Testing an app that uses Linked billing (in beta on Claude Platform) involves two roles with different requirements. One person can fill both, but it helps to keep them apart.

**The app owner grants access.** This person needs the Admin role in the organization that owns the app, and the app must already be set up for Linked billing. The work happens in the Claude Console. The owner opens the app from the OAuth apps page, goes to the **Settings** tab, and locates the **Test users** list beneath **Who can link**. For each tester, the owner types the email address of that person's Claude account and clicks **Add**. A final click on **Save changes** completes the task.

**The tester links and pays.** A tester connects an organization to the app, and either the Admin role or the Billing role in that organization is enough. The linked organization then pays Anthropic real money for the requests that the app bills to it, on the same basis as any customer. Anyone linking while the app isn't live has to choose a monthly spend cap of $50 USD or less.

| | App owner | Tester |
| --- | --- | --- |
| Role | Admin | Admin or Billing |
| In which organization | The one that owns the app | The one being linked |
| Main action | Adds addresses and saves | Links and sets a cap |

The two sides overlap in one case. Until the app is live, a tester may link the very organization that owns the app.